**Apify in the Claude marketplace**

Apify is one of the connectors offered in the Claude marketplace, with a listing at claude.com/marketplace/plugins/apify-connector. The page carries an "Add to Claude" link and sums up the product in one line: "Extract data from any website with thousands of scrapers, crawlers, and automations on Apify Store."

Three terms in that line describe the kinds of tools involved. A scraper is a program that pulls information out of web pages. A crawler moves from page to page by following links. An automation carries out a task on the web without a person performing each step. The listing places thousands of such tools on Apify Store.

The listing makes a claim about scale as well. It calls Apify "the world's largest marketplace of tools for web scraping, crawling, data extraction, and web automation." That ranking is the listing's own description of Apify, and it covers four activities: scraping, crawling, extraction and automation.

What a user gets, according to the listing, is structured data, meaning information organized into a consistent format instead of left as raw page content. Five categories of site are named as places to get it from: social media, e-commerce, search engines, maps and travel sites. The list ends with "or any other website," so the five categories serve as examples and do not mark the limit of what the listing claims Apify covers.